`conversation_preferences` and `cowork_global_instructions` are the two text fields in each item returned by the Claude Compliance API's beta endpoint `GET /v1/compliance/organizations/{org_uuid}/user_preferences`. The first holds the member's "Instructions for Claude" text from their personal settings. The second holds their "Global instructions" text for Cowork, Claude's desktop agent. Leading and trailing whitespace is removed from both. Either field is `null` when the text was never set, was cleared, or is withheld after a domain claim or an account move.